# When Legacy ZDR is not enough

A workspace on Legacy ZDR meets two limits that depend on permission from Anthropic. The first concerns models that require data retention. Such a model works from a Legacy ZDR workspace only when Anthropic has authorized the organization to use it under Legacy ZDR, and otherwise the requests fail. The second concerns the Cyber Verification Program, which an organization on Legacy ZDR can use only with a data retention exemption that covers the program.

Enterprise Frontier Safeguards (EFS), currently in beta and open to eligible organizations, offers one way forward. Requests that fail under Legacy ZDR can be sent from an EFS workspace, and the Cyber Verification Program works with EFS on some platforms, though not necessarily on yours. EFS is Zero Data Retention (ZDR) because Sealed Safety Data goes to storage that the customer owns.

For the failing model requests there is a second route, a workspace on Anthropic-managed storage. Anthropic keeps encrypted copies of that workspace's prompts and responses, and for this reason the workspace is not on EFS. Enterprise Data Controls belongs on this side: its workspaces stay on Anthropic-managed storage, and the storage location of Sealed Safety Data is the chief thing that separates it from EFS. An organization on Claude Platform that takes this path still has two controls available. It can use a customer-managed key, and it can turn off Anthropic Human Review.

Storage is a separate matter from training. Anthropic does not train Claude models on enterprise data without explicit permission.